**Updating a release-notes file: three edits and one failure**

A user asks Claude to tidy `NOTES.md`, and the application has declared the Claude API text editor tool (`text_editor_20250728`). The field `tool_use.input.command` names each operation, and three of its values change files. Before any of them runs, the application confirms that `path`, which is untrusted model output, lies inside a fixed project root.

**Edit 1, a heading at the top.** `insert` places `insert_text` after the line numbered `insert_line`, and `0` means the beginning of the file.

```json
{"command": "insert", "path": "NOTES.md", "insert_line": 0, "insert_text": "# Release notes\n"}
```

**Edit 2, a typo.** `str_replace` swaps `old_str` for `new_str`.

```json
{"command": "str_replace", "path": "NOTES.md", "old_str": "recieve", "new_str": "receive"}
```

Suppose the misspelling occurs on two lines. The command is defined to replace exactly one occurrence, so two matches are an error, just as zero matches would be. The handler changes nothing and replies with a `tool_result` that carries the call's `tool_use_id`, the error text and the error flag:

```json
{"type": "tool_result", "tool_use_id": "...", "content": "old_str matched 2 times; exactly one match is required", "is_error": true}
```

That reply gives Claude what it needs to recover, for example with an `old_str` long enough to be unique.

**Edit 3, a rewrite.** `create` takes `path` and `file_text`.

```json
{"command": "create", "path": "NOTES.md", "file_text": "# Release notes\n\nFirst entry.\n"}
```

Since `NOTES.md` already exists, `create` overwrites it, and the handler makes a backup before writing.